**Q: So Spellbook's strategy is to build on other companies' foundation models and benefit as they improve, rather than train its own. Have I got that right?**

A: That matches what its CEO said. In Anthropic's case study, Scott Stevenson stated, "We've built an incredibly differentiated product by building on top of foundation models and capturing the gains of their continued improvement." The case study adds that each new model had pushed the ceiling higher and that Spellbook is built to capture whatever comes next. The legal AI company tried fine-tuning early and abandoned it, betting on the engineering around foundation models. It runs a suite of mostly Claude models on the Claude Platform. According to Stevenson, "Most of the value we add is in the harness that goes around the models."